**What does the `inference.gateway` block have to contain on a self-hosted Claude Managed Agents server? A skeleton would help.**

Three settings are required, and none has a default:

```yaml
inference:
  provider: gateway
  gateway:
    url: "https://gw.example.com/claude"
    format: anthropic-messages
    model_map:
      "<id-agents-name>": "<id-gateway-expects>"
```

`inference.gateway.url` is the address that receives model calls. `inference.gateway.format` names the request format your gateway accepts: `anthropic-messages`, `bedrock-invoke`, or `vertex-raw-predict`. `inference.gateway.model_map` pairs each model ID that agents can name with the ID the gateway expects. It's file only, and every value needs quotes. These keys apply only when `inference.provider` is `gateway`. Outside this block, `inference.credentials.supplier` is required too.